**`too_many_connectors`**

`too_many_connectors` is an HTTP 400 error code in the beta Connectors API on the Claude Platform. It covers two cases. In the first, the organization has more connectors than the endpoint can list. In the second, the `enabled` filter is in use and the organization has more connector tool restrictions than the endpoint can filter by. Retrying will not help. The error message says whether listing without `enabled` will.

```json
{"error_code": "too_many_connectors"}
```